**What does "active members, by group" tell me in Claude Enterprise analytics?**

It shows whether adoption is spread across your groups or concentrated in one. That makes it a breadth signal, the kind that measures how many members use Claude as opposed to how heavily each one relies on it. When the figure is low for a group, look at access and awareness by asking two questions: does that group have Claude, and has it been properly enabled? Suppose an Ops group is flat at about ten percent active while others climb. Asking the Ops lead may reveal that field staff simply haven't had their team enablement session yet.